**Can Terraform finish key attachment on Google Cloud by itself?**

*My provider block targets Claude Models on Google Cloud (Anthropic managed). I assumed the whole encryption key setup would live in Terraform. Does it?*

Only part of it does. On Claude Models on Google Cloud (Anthropic managed), you apply the `anthropic_external_key` resource with the Anthropic Terraform provider. The remaining work, verifying the key and attaching it to the workspace, happens in the Claude Console. The "Set up CMEK with Google Cloud KMS" guide describes those steps.

This path applies because of the platform your provider block uses, not because of where the key lives. Grant Anthropic access to the key before attaching it. After attachment, the key can't be detached or replaced.